**Whole view or magnified crop in Claude's browser use tool**

An overall picture of what the browser shows and a magnified detail are separate requests in the browser use tool (`browser_toolset_20260801`) on the Claude API. The overall picture, an `image` block of the viewport, comes from `screenshot`. A tiny label or a cramped control may be hard to make out at that scale, so a second member crops a rectangle and upscales it. The rectangle is four viewport-pixel values in the order `[x0, y0, x1, y1]`, passed as `region`, and the member is `zoom`.